Only an answer of `True` lets a desktop action go ahead when approval is configured on the Anthropic Python SDK's beta computer toolset, `computer_toolset_20260801`. Returning `False`, `None` or any other value blocks the call. A callback that raises an exception blocks it too, and raising `ToolError` (imported from `anthropic.tools`) is how the callback chooses the wording of that refusal. The check happens before every call runs, and it comes from the function handed to the constructor's `confirm` option.

```py
# MyDesktop is your subclass of BetaAbstractComputerToolset20260801
desktop = MyDesktop(backend, confirm=confirm)
```